To break a bond's spread into parts, the bond relative value workflow in the LSEG Financial Analytics Plugin requires a credit spread curve. Claude locates the curve by searching on country/issuerType, and only after that search does it calculate the curve. Both operations go through the `credit_curve` tool, following the instructions in the plugin's `/analyze-bond-rv` command in the anthropics/financial-services GitHub repository.